**Decision path: from a Claude API speed complaint to the right next step**

Follow these branches when someone brings a performance complaint to `/claude-api latency-optimize`, the subcommand of the `/claude-api` skill that cuts time per completed task.

**Branch A: Does anyone wait for the responses?**

- *No.* Latency work is the wrong fit. Say so, and turn to `/claude-api cost-optimize` and Batch Processing.
- *Yes.* Continue with whichever branch matches the complaint.

**Branch B: Is the complaint that prompt caching isn't working, or that the code may be altering history?**

Read the loop that calls the Claude API. Check whether a cache breakpoint (the marker that prompt caching relies on) is set. Then look for anything that edits, trims or reorders earlier messages, `system` or `tools` from one call to the next.

- *Nothing changes them.* Report that plainly as the finding.
- *Something changes them.* Say where, and offer `/claude-api preserved-thinking-migration` once. If the user agrees, carry on with it in the same session.

**Branch C: Is the question whether the prompt could be shorter or cleaner?**

Answer for the code at hand first. If the prompt text itself is the lever, meaning the thing whose change could shorten the wait, bring in `/claude-api prompt-audit` as part of the answer, within these limits:

| Used | Not used |
|---|---|
| The audit's pattern tables | Its billed checks |
| Its keep list | Its full report |
| A brief note of where, which pattern, and what to do | Its diff |

This pass is read-only and puts no questions to the user.

**On branches B and C,** a change is called a win only after the project's eval shows that quality held and a measurement shows that the wait fell on that workload.